**Getting a list of an organization's API keys**

To see which API keys an organization has, send an HTTP GET request to `https://api.anthropic.com/v1/organizations/api_keys`. The Claude API names this operation List API Keys, and its path is `/v1/organizations/api_keys`. Results come back one page at a time, 20 keys per page by default, so an organization with many keys may need several requests. One group is left out unless explicitly requested: Admin API keys.